"Make it faster", "find what you can" or an idea to try, when given to `/claude-api latency-optimize` in the claude-api skill, is a request for changes and already counts as a yes to edit the working tree. It is not a yes to spend money or to commit; each of those needs its own approval. The edits remain uncommitted and are made one change at a time or each as its own patch, so any one can be reverted alone. Every edit is a proposal until measured.